Thinking blocks that carry progress updates go back to Claude like any other thinking block. A progress update is a short note between tool calls, shown through a Messages API beta on models such as Claude Opus 5.5. Its visible text is a summary, and returning the block is what gives Claude the full note on the next request. In Python, append the entire response content as the assistant turn before adding the tool result:

```python
messages.append({"role": "assistant", "content": response.content})
```

Here `messages` is the conversation list and `response` is the result of `client.beta.messages.create`.